"Living suite" describes how an eval, the test set that scores Claude models, prompts or configurations, is best treated over time. Three kinds of upkeep are involved. New failure modes seen in production become cases. Saturated items are hardened. The judge that grades outputs is re-calibrated when it drifts. The practice is worth suggesting whatever an audit of the eval finds, including when the audit finds nothing wrong.